`web_fetch.url_sources.client_tool_results.only.tools` belongs to the `anthropic_beta_agent` resource, with which the Anthropic Terraform provider defines a Claude Managed Agents agent. The list names the custom tools whose results contribute URLs that the web_fetch tool may fetch. It accepts between 1 and 128 entries, and each entry must have a different name. Because an empty list is rejected, "none" is the setting that allows no tool's results. Below, `tool_a` is a placeholder for a custom tool in the same `tools` array:

```terraform
client_tool_results = {
  only = { tools = [{ name = "tool_a" }] }
}
```